**Won't the capital F keep `*File` away from `Profile`?**

*A reviewer flagged `aws-external-anthropic:*File` in my Claude Platform on AWS policy. But "Profile" has a lowercase f, so surely there's no overlap.*

Your reviewer is right, because IAM matches action names case-insensitively. "Profile" ends in "file", so the pattern also matches `CreateUserProfile`, `GetUserProfile`, `UpdateUserProfile`, and `DeleteUserProfile`. It has a gap as well: it matches `CreateFile`, `GetFile`, and `DeleteFile` but misses `ListFiles`, which ends in "files".

Whether you are granting or denying Files API access, spell out the four actions:

```text
aws-external-anthropic:CreateFile
aws-external-anthropic:GetFile
aws-external-anthropic:ListFiles
aws-external-anthropic:DeleteFile
```